**`disableRemoteControl`**

`disableRemoteControl` is the Claude Code setting that turns off Remote Control. Its scope is `Any file`, so it is accepted in the user file `~/.claude/settings.json`, the project file `.claude/settings.json`, the local file `.claude/settings.local.json`, and the managed settings that an organization deploys. It is grouped with the remote, desktop, and notification settings.